`getMeetingSDKYTDUsage()` calculates year-to-date Zoom Meeting SDK usage through the Reports API, as shown in the minutes-calculation guide of the partner-built Zoom plugin (anthropics/knowledge-work-plugins). For every month from January to the current one, it fetches `getDailyUsageSummary(year, month)`, which aggregates Zoom's daily report for that month, and it does so in parallel. It adds up meetings, minutes and participants, then returns those totals with a monthly breakdown and monthly averages.

```javascript
const monthPromises = [];
for (let month = 1; month <= currentMonth; month++) {
  monthPromises.push(getDailyUsageSummary(year, month));
}

const monthlyResults = await Promise.all(monthPromises);

const ytdTotals = monthlyResults.reduce((acc, month) => {
  acc.totalMeetings += month.totalMeetings;
  acc.totalMinutes += month.totalMinutes;
  acc.totalParticipants += month.totalParticipants;
  return acc;
}, { totalMeetings: 0, totalMinutes: 0, totalParticipants: 0 });
```